Across 50+ global exchanges, Claude can retrieve price data for bonds, commodities, ETFs, cryptocurrencies, forex pairs and stocks by way of a marketplace connector. The prices come in OHLCV form (open, high, low, close, volume), and both current real-time values and historical records are offered. This capability is listed for Twelve Data, a financial market data connector in the Claude marketplace.